A support engineer at a virtual property tour company is reading logs of failed attempts to enter a video call, and she wants to know what each error label means. The tours run on the Zoom Video SDK for Web. The Zoom plugin's guide to that SDK handles three `error.type` values from `client.join()`, the call that joins a session.

`INVALID_PARAMETERS` is logged as invalid join parameters; the call's parameters are `topic`, `signature`, `userName` and `password`. `INVALID_OPERATION` is logged as a duplicate operation. `INTERNAL_ERROR` is logged as service unavailable. In each of the three cases the guide's code prints `error.reason` after the label:

```javascript
console.error('Duplicate operation:', error.reason);
```

Any other type falls to a default case that logs `'Join failed:'` with the whole error, so she reads those entries in full.